**Terminal prompt inside Claude Code: possible? And can it get at what the session costs?**

Both are covered by the status line. Claude Code 1.0.71 added a customizable status line, which lets you add your terminal prompt to Claude Code. The command for it is:

```
/statusline
```

Cost data came later. In Claude Code 1.0.85, the status line input began to include session cost info. So the customizable status line itself dates from 1.0.71, while session cost information has been part of the input it receives since 1.0.85.